No approval prompt appears by default when a Claude Managed Agents (beta) agent runs a `bash` command that contacts an external site. That behavior comes from `always_allow`, the permission policy that the agent toolset starts with. If the environment has `unrestricted` networking, where nearly any internet host is reachable, two mitigations deserve consideration: watching the events of the session, and setting the permission policy of `bash` to `auto` or `always_ask`.